Marshall Gould, co-founder and CEO of Juno, stated the company's diagnosis target in Anthropic's case study: Juno wants "to take the average time to diagnosis from 7.6 years down to just a couple of months, if not days." The 7.6-year figure is the average that studies have found for correctly diagnosing rare conditions in the U.S. Juno is an AI health assistant for chronic illness whose agents run on Claude.